**Where to look for a file's classification marking**

An engineer is building a nightly export for an architecture studio that uses Claude Enterprise. The export pulls chat messages, file details, and activity events, and she wants to know which of those calls can tell her how an uploaded spreadsheet was classified.

The classification is a Microsoft Purview sensitivity label (MIP label), and the Compliance API can return it in three places, each time in a `purview_sensitivity_labels` field:

- Get file metadata, for files in chats.
- The `files` entries of Get chat messages.
- The `claude_file_uploaded`, `claude_project_file_uploaded`, and `claude_project_document_uploaded` activities in the Activity Feed.

Because her export already fetches chat messages, it can take labels from each message's `files` entries. When it holds only a chat file's ID, Get file metadata is the call to make. The three upload activities give her an event-based view. Labels are in beta for Claude Enterprise organizations.